Suppose a skill in Claude Desktop for Claude for Government needs some reference material, and the formatting of that material is unimportant. Storing it as a Word, Excel or PowerPoint file would make Claude depend on **Advanced file analysis in Chat** to open it during a chat. Claude has no such dependency for text, so the better format in this case is a `.md` or `.txt` file.